`thread_unsupported_request` is the 400 error code returned when a Messages API request with `thread` carries a fifth `cache_control` breakpoint. The `thread` field belongs to message threads, the Claude beta feature (header `message-threads-2026-08-12`) for server-stored conversations, and the maximum there is 4 prompt caching breakpoints per request. Two things count that are easy to overlook. A top-level `cache_control` uses one of the 4. Breakpoints placed on `system` and `tools` in the create request count again on each continue request, even though a continue request doesn't send those fields.